**Every call to my MCP server's tools in Claude Code comes back "No such tool available". How do I debug this?**

Start with the server's connection status. One `No such tool available` error can be ignored because Claude reads it and moves on, but repeated failures on one MCP server's tools mean the server itself needs a look. There are two ways to see its status.

Inside the Claude Code session:

```text
/mcp
```

From your shell:

```bash
claude mcp list
```

If the server shows as failed, reconnect it from `/mcp` in the session. The error itself means that Claude called a tool name that isn't in the session's tool list.